**One model name across providers in Claude Code telemetry**

Teams that collect Claude Code's OpenTelemetry data from several providers can group it by a single consistent model name. Version 2.1.345, released December 10, 2026, extended the telemetry with per-request cost, per-request context window size, and an event emitted for plugins that fail to load. For a model name that is identical whichever provider is used, the same release added `canonical_model`.